Every sighting note in a birdwatching app goes through a separate translator into English, then to Claude for a summary, then back again. The developer built this detour assuming that notes typed in Spanish, Hindi or Georgian script could not be sent directly.

Claude's multilingual support, available on every model including Claude Sonnet 5.6, is meant for this job. Claude processes input and generates output in most world languages that use standard Unicode characters, so the app can send the original note through the Messages API and request a summary in the same language.

Quality is uneven, however. Widely spoken languages are particularly strong, and languages with fewer digital resources retain meaningful capability. Before removing the translator, the developer should test real notes in each language that the app's birders use.